A freelance bookkeeper needs a clean invoice design but has no design training. She can describe what she wants in a paragraph, and she would like to see drafts and adjust them before filling in any client's figures.

With the Orshot connector, Claude can create and refine Orshot studio templates from a brief, meaning her written description of the design. Interactive inline previews show the template as it develops, so she can ask for changes and look again.

Once the template is ready, Claude can render it with her data. The same ability applies to any Orshot template. Orshot's listing gives OG images (link preview images), ad creatives, certificates, invoices, carousels and reels as examples. She writes the brief, refines the result with Claude, then supplies each invoice's details and asks for a render.